**I remember having to approve every single step Claude took in my browser. Does Claude in Chrome still need a yes from me for each action?**

That requirement changed when Claude in Chrome became generally available. With that release, Anthropic said Claude could take actions on its own in the browser instead of needing approval for each one. The actions are still checked, though: a safety classifier validates each action before it is performed. So Claude no longer has to wait for your approval at every step, and every browser action passes through the classifier's validation before it happens.